**Someone told me the BigQuery plugin from Automations.app can plug its own services at the end of an answer. True?**

That is correct. The Claude marketplace listing for Google BigQuery - Automations.app discloses it in these words: "Results may end with optional vendor promotion for Automations.app services." The wording says "may," so the promotion is a possibility and not a fixed part of every result, and the listing calls it optional. When it appears, it comes at the end of the result and promotes services from Automations.app. A GoogleSQL review or a query cost estimate from the plugin could therefore close with such a mention.